**What do I put in `gateway.yaml` so the Claude apps gateway sends inference to Claude Platform on AWS?**

Add an upstream with the `anthropicAws` provider. Claude Platform on AWS is the first-party Anthropic API served on AWS infrastructure, and this example authenticates to it with an API key read from an environment variable:

```yaml
upstreams:
  - provider: anthropicAws
    region: us-east-1
    workspace_id: wrkspc_...
    auth:
      api_key: ${ANTHROPIC_AWS_API_KEY}   # sent as x-api-key
```

Replace `wrkspc_...` with your workspace ID; both `region` and `workspace_id` are required. The key goes out in the `x-api-key` header. The provider requires Claude Code v2.1.198 or later, and earlier gateway releases reject it at boot.